A studio producer is about to start a new mobile game feature. She wants to see which larger efforts already exist in Linear, look closely at one of them, set up a new one for the feature, and revise it later as plans shift. She asks whether this can happen through Claude.

Four project tools in the Linear connector for Claude correspond to those steps:

- `list_projects` for listing projects
- `get_project` for retrieving one project
- `create_project` for making a new project
- `update_project` for changing an existing project

These four are the project tools among the 22 tools that the connector lists in the Claude marketplace on claude.com. The listing describes managing projects in Linear with natural language, and it offers an "Add to Claude" option for adding the connector.